"path escapes the project root" is example content for the error `tool_result` that a Python file-writing tool loop on the Claude API returns when a model-supplied path resolves outside the allowed directory. The result sets `"is_error": True`, and the write is skipped. For an accepted call, the tool receives the resolved path `target` in place of the raw one. Here `ROOT` is the resolved project root and `run_tool` is the application's own executor.

```python
target = (ROOT / args["path"]).resolve()
if not target.is_relative_to(ROOT):
    tool_results.append({"type": "tool_result", "tool_use_id": block.id, "is_error": True,
                         "content": "path escapes the project root"})
    continue
tool_results.append({"type": "tool_result", "tool_use_id": block.id,
                     "content": run_tool(block.name, {**args, "path": str(target)})})
```